Reviewing a pull request, an engineer on a payments team sees that the generated fix guards exactly the one line the scanner reported, while the flawed logic underneath stays as it was. She wonders whether that is enough. Anthropic's guide "Using LLMs to secure source code" (May 27, 2026), which covers finding and fixing vulnerabilities with Claude Opus, warns that models may address a finding narrowly at a specific call site, meaning one place where the buggy code is invoked, instead of at the root cause. The remedy it suggests is simple: prompting the model to identify and fix the root cause can be effective. The engineer therefore rewrites her patching prompt so that it asks explicitly for the underlying cause to be found and fixed, not only the reported location.